Before her team adopts Claude Code cloud sessions, an engineering manager named Oona asks where her developers' GitHub tokens end up when Claude clones and pushes from a remote machine. She also wonders whether tightening network access changes how GitHub is reached.

In Anthropic-hosted cloud environments, every GitHub operation goes through a dedicated GitHub proxy that keeps the real GitHub credentials outside the session's virtual machine. This arrangement is independent of the environment's network access level.

If her organization routes sessions to a self-hosted environment, which runs on its own runners, the answer differs. Those sessions authenticate git operations with credentials that the deployment provides. The options include credentials minted per session and an opt-in to the same GitHub proxy that Anthropic-hosted environments use.